Rafael maintains two C# programs for a veterinary clinic: an older WinForms front-desk tool and a newer WPF one. Both need video consultations, but the library he has chosen, the Zoom Video SDK for Windows, is a C++ library.

The video-sdk/windows skill in the partner-built Zoom plugin describes the route for each. A WinForms app reaches the SDK through a C++/CLI wrapper, a layer that connects native C++ to .NET. It uses the Raw Data Pipe to receive YUV frames, converts YUV to Bitmap, and uses InvokeRequired for thread marshaling. A WPF app uses the same wrapper and adds Bitmap-to-BitmapSource conversion, the Dispatcher and Freeze(). Rafael can therefore write one wrapper, use it in both programs, and add the extra conversion step for the WPF tool. The skill details both options in `examples/dotnet-winforms/README.md`.